**Tracing a change in Inference hooks coverage**

An administrator notices that a contractor's prompts no longer reach the AI security server that the organization's Inference hooks (Claude Enterprise only) use for allow or deny verdicts. The organization's Activity Feed helps explain what changed.

Start with role permission changes. Edits to the exclusion list are logged as `rbac_role_permission_added` and `rbac_role_permission_removed`, so look for those two names. Only someone with identity management permission can change exclusions. Changes to the **Inspect** setting and to the set of inspected roles are recorded in the feed too.

Next, confirm that an exclusion could explain the gap. Exclusion needs **Limit by role** turned on and a role picked in the selector labeled **Select roles to exclude**. That role must be a custom role that the organization created, because built-in roles aren't offered. The contractor must both hold the role and be set to **Custom roles**; an assignment alone leaves the member inspected. The exclusion applies to the contractor's interactive sessions. Role holders are managed from the roles admin page, reached through **Manage roles**.

If the exclusion list is empty, see whether **Inspect** was moved to **Only selected roles**. An empty list is expected in that case, since an organization can't combine exclusions with selected roles and has to remove every excluded role before switching.

To restore inspection for everyone, turn **Limit by role** off. Note the excluded roles first if you may want them again: once you confirm, the change removes all of them and turns **Only selected roles** off.